# Practice exercises: capabilities and limits of Claude Sonnet 5.6

**Exercise 1.** An integration defines 90 tools with strict tool use. Can one Claude API request carry them all?

*Answer.* On Claude Sonnet 5.6, the count fits: its higher schema complexity limits allow 256 strict tools per request. Claude Sonnet 5.5 allows 20.

**Exercise 2.** A designer wants `display: "titles"` to add headings above each thinking summary. What is wrong with the plan?

*Answer.* Thinking titles, short streamed labels of what Claude Sonnet 5.6 is working on, replace the summary. They let an interface show progress, and they are in beta on Claude 4 and later models.

**Exercise 3.** A request to Claude Sonnet 5.6 has no system prompt. Does the writing-speed note still use context?

*Answer.* Yes. The API adds the note, which supports rough time estimates, in every case, and no parameter turns it off. Its text is unbilled but counts toward the context window and any task budget.

**Exercise 4.** One conversation escalates from Claude Sonnet 5.6 to Claude Opus 5.6. Another moves the opposite way. Which keeps its reasoning?

*Answer.* Only the first. Claude Sonnet 5.6's thinking blocks, which hold its reasoning, carry over to Claude Opus 5.6 and no other model. Moving from Claude Opus 5.6 to Claude Sonnet 5.6 doesn't keep the reasoning.

**Exercise 5.** A conversation leaves Claude Sonnet 5.6 for Claude Opus 5 and will return later. Should the client delete the Claude Sonnet 5.6 thinking blocks?

*Answer.* No. The API drops them from the Claude Opus 5 request itself. Sending the full history lets Claude Sonnet 5.6 read them after the switch back.